An administrator of a Claude Enterprise organization who wants to know when a member was last active within a period can get that day from the Claude API. A call to `GET /v1/organizations/analytics/users` (List User Activity, in beta), made with a `read:analytics` API key, can report the latest UTC day with counted activity inside the requested window. That value arrives as `last_activity_date`, either a YYYY-MM-DD string or null. Code that reads it should allow for a missing key, because organizations without last-activity reporting enabled get rows that omit it.